**Q: Our analysts make spreadsheets and docs as artifacts all day. With our own key on Claude Enterprise, what's encrypted, and can they still pass links around?**

Artifact content in conversations and the **Artifacts** tab is encrypted with your customer-managed encryption key (CMEK). That covers these types:

- Claude Design
- Claude Slides
- Claude Docs
- Claude Data
- Claude Motion
- Claude Sheets
- Claude Whiteboards
- Design systems, which are in beta

Sharing is narrower under CMEK. An analyst can share an artifact with colleagues within your organization, but artifacts can't be shared publicly. Data from the retired standalone Claude Design app at claude.ai/design is a separate case and might not be encrypted under your key.